`/claude-api` is a Claude Code command whose availability was narrowed in version 2.1.285, released September 29, 2026. That release changed it so that it can no longer be run from Remote Control clients. Someone connected to a Claude Code session through Remote Control on that version cannot invoke `/claude-api` from the client.